Client-facing status summaries often end up in the client's hands, which makes them communications worth recording. For that reason, the legal-clinic plugin in Anthropic's claude-for-legal GitHub repository pairs the summary step with a logging offer. Whenever `/status client` produces a summary written for the client, the guidance is to offer adding it to that case's dated record of contacts. The record is kept by the skill named `/client-comms-log`, which lists this pairing among its integrations.